Summarizing meetings on a given topic, pulling the recording resources of a past meeting such as last week's all-hands, and creating a Zoom Doc from a recap are the kinds of request shown as examples for Zoom's MCP (Model Context Protocol) tools in the partner-built Zoom plugin. One sample request is treated differently: "I need to reschedule a meeting" goes to the plugin's REST API skill. All of these example prompts come from "Search and Act", a guide in the zoom-mcp skill within Anthropic's knowledge-work-plugins repository.